Less ambiguity, better consistency and more confident commercial credit decisions at scale are benefits claimed in a Claude marketplace listing for a credit and portfolio risk product. The listing ties those benefits to the D&B Commercial Graph™, which powers the product, and to the D‑U‑N‑S® Number, which anchors it and which the listing describes as the "global standard." The product is D&B Finance Analytics, available to those who hold its license.